**When a build goes red, I assume the BrowserStack plugin for Claude gives me a log fetcher and nothing more for debugging?**

Logs are only one part. The BrowserStack plugin does have `getFailureLogs`, but its Claude marketplace page names six more build and debugging tools: `fetchRCA`, `fetchBuildInsights`, `fetchAutomationScreenshots`, `fetchSelfHealedSelectors`, `getBuildId`, and `listBuildId`. The listing separately says users can get AI root cause analysis and suggested fixes, in addition to pulling failure logs. One further tool on the page is `help-asset-upload`, which stands out because its name is hyphenated while the other tool names use camelCase.